One unedited prompt, sent to two Haiku models, yields two token counts, and the larger is approximately 30 percent above the smaller. How far apart they actually fall depends on what the prompt contains. The smaller count comes from Claude Haiku 4.5. The larger comes from Claude Haiku 5.5, which splits text into tokens with the newer tokenizer that it has in common with Claude 4.7 and later models.